**Tool output in my Claude remote session exports cuts off around 10 KB. I tried setting the limit to 0 for "unlimited" and got an error. How do I lift it?**

Use `-1`; a value of `0` returns 400 Bad Request. The Compliance API remote session messages endpoint (Claude Enterprise only) has two byte caps for tool blocks: `tool_use_input_max_bytes` and `tool_result_max_bytes`. Each defaults to 10,000 bytes. Passing `-1` selects the server maximum, about 1 MiB for each string, so it isn't unlimited.

```bash
curl --fail-with-body -sS -G \
  "https://api.anthropic.com/v1/compliance/apps/sessions/remote/cse_01WpQrStUvXyZaBcDeFgHjK6/messages" \
  -H "x-api-key: $ANTHROPIC_COMPLIANCE_ACCESS_KEY" \
  -H "anthropic-version: 2026-10-21" \
  --data-urlencode "tool_use_input_max_bytes=-1" \
  --data-urlencode "tool_result_max_bytes=-1"
```